An architect at a ticketing company is planning for a Model Context Protocol (MCP) server that tells clients when a booking changes. Her whiteboard holds four open questions: how the server calls back, how a client signs up and stops listening, what delivery means, and whether messages keep their order.

Those four questions line up with the specification work of the MCP Tasks and Events Working Group. The group produces SEPs, numbered MCP specification proposals, that define the trigger/callback mechanism, the subscription lifecycle, delivery semantics, and event ordering guarantees. Its events specification is SEP-3415: Events Extension, which the group lists with the status Final. She should check each whiteboard question against SEP-3415 before settling on a design, and the matching repository is `modelcontextprotocol/ext-events`. It is a different document from SEP-2663: Tasks Extension, which specifies Tasks, MCP's durable asynchronous execution.